**Arctic Wolf AI Security Assistant, Cogent and Hai**

The Arctic Wolf AI Security Assistant, Cogent and Hai are cybersecurity products in the Powered by Claude directory on claude.com. Arctic Wolf's assistant gives customers self-guided access to security insights within the Aurora Platform, combining that platform's data lake with expertise from Arctic Wolf's global security operations centers (SOCs). Cogent calls itself the world's first AI Taskforce for enterprise cybersecurity teams and says it fully automates the Vulnerability Management lifecycle. Hai is HackerOne's coordinated team of AI agents; its listing says it analyzes findings, prioritizes validated risk, generates guidance and mobilizes fixes.